**Claude API says my thinking blocks "cannot be modified". Same thing as the conversation-binding error?**

No, it's a lookalike. The prefix check error, raised when content before a thinking block changed, says "The block is bound to a different conversation", and the beta setting `thinking.block_binding.prefix_mismatch_behavior` is meant for that case. Setting it might not clear errors that lack the phrase. Those include:

- your message, which says "cannot be modified"
- a message that stops right after "Invalid `signature` in `thinking` block"
- a message about `budget_tokens`
- a message about `temperature` or a prefilled reply

The second one is easy to confuse, because the binding error opens with the same words before continuing. Read the full message before reaching for `"drop_block"`.